A tile manufacturer has three plants, each letting Claude query production data, and each handed over its own certificate material at deployment. One developer hopes a single runbook can rotate all of them. Each is a Claude Enterprise MCP tunnel, and the certificate authority (CA) replacement procedure depends on what was supplied.

The first plant supplied a CA and its key. That shows as `caSecret` in Helm values, or `--ca-dir` on the Docker Compose `setup` service, and calls for "Replace your own CA." The second supplied only a server certificate, which shows as `serverCertSecret` in Helm values and as nothing on the Compose `setup` service. Its procedure is "Replace the CA of your server certificate." The third was installed with `kubectl apply`. Every `kubectl apply` or Kustomize install follows the server certificate procedure too, using the Helm steps.